An audio-drama studio feeds Claude a big series bible and asks for a whole season of scripts. The developer measured the bible and priced the job from its size alone, but the season takes several continuations to complete.

That estimate misses how the prompt changes under Resumable Messages, the beta feature that continues a paused turn through resuming requests. Each resuming request is billed for the earlier output that the model sees, as input. Scripts already written thus add to the series bible, and the prompt gets larger as the turn goes on.

On some models, this growth can trigger long context pricing for a resuming request. The developer should check whether long context pricing applies to the chosen model, and size the estimate on the bible plus the earlier output.